**One engine behind MCP Inspector load testing**

MCP Inspector load testing, which calls a server repeatedly and concurrently and summarizes the result, is built on a single engine. Three front ends sit in front of it: the web client, the CLI and mcpdo. Since the engine is shared, a setting such as concurrency means the same thing in all three, its default is the same, and each summary field has one meaning wherever the run was started.